The iubenda plugin for Claude lets users configure a cookie consent banner, the banner that collects cookie consent from a site's visitors, in plain language. Its Claude marketplace listing names three configurable aspects: position, colors, and consent behavior. The plugin, which generates a privacy policy, a cookie policy, and terms and conditions, also lets users update their documents whenever their site changes.